**I'm estimating costs for moving from the code execution tool to Claude Managed Agents. Do I add container hours and session hours together?**

No, leave container hours out. The code execution tool has a container-hour billing model, but when you use Claude Managed Agents, session runtime takes its place. You aren't charged separately for container hours on top of it.

Your estimate needs tokens at the model's standard rates and session runtime at $0.08 USD per session-hour of `running` status, plus any web searches at $10 USD per 1,000. Those are Anthropic's rates; if you run on Amazon Bedrock, AWS bills the sessions and they don't apply.